A head of content at a mid-sized retailer is drafting a budget request and wants a real example of a marketing team getting more done with AI help. His finance director will ask how solid the number is.

HubSpot's Claude case study offers one figure: productivity increases of up to 40% across web development and content creation workflows. HubSpot's marketing team reported the gain and credited it in part to the use of Claude, not to Claude alone. The finance director's question has a stated answer too. The figure comes from HubSpot's internal analysis of select customer implementations within specific departments through 2025. It is described as illustrative only, and results vary by configuration, usage and context, so he can cite it as HubSpot's experience but not as a forecast for his own team.